**`gcloud auth application-default print-access-token` for List Memory Versions**

`gcloud auth application-default print-access-token` prints the Google Cloud application-default access token that authenticates a call to the beta List Memory Versions endpoint on Google Cloud (Anthropic managed). That endpoint lists a memory store's version history. In curl, shell command substitution runs the command and inserts its output after `Bearer` in the `Authorization` header.

```bash
-H "Authorization: Bearer $(gcloud auth application-default print-access-token)"
```